A lesson-plan builder delegates each unit to a helper agent. Teachers stare at a spinner while a unit is written, and the developer wants the words to appear on screen as they are produced.

Claude Managed Agents (beta) offers live previews for this. In a multiagent session every subagent runs in its own thread, and each thread has a stream endpoint that takes the same `event_deltas[]` parameter as the session-level stream. To watch one subagent's text while the model generates it, open that thread's stream and opt in:

```
GET /v1/sessions/{sid}/threads/{tid}/stream?event_deltas%5B%5D=agent.message
```

Here `{sid}` is the session id and `{tid}` is the thread id, which the `session.thread_created` event supplies as `session_thread_id`. The `%5B%5D` is the URL-encoded pair of square brackets. Only plain assistant text is previewed, so the helper has to write the unit as an ordinary message in its thread.